**Telling identity-provider groups from hand-made ones in Claude Enterprise**

*Some of our Claude Enterprise groups were synced from our identity provider, and others were set up by admins in the claude.ai interface. I'm writing an inventory with the Admin API and would rather not guess from group names. Is the origin recorded anywhere?*

Yes, each group carries a `source_type` field that records its origin. A value of `direct` marks a group created in claude.ai, while `scim` marks a group provisioned by your identity provider.

List the groups with `GET /v1/organizations/rbac_groups` and sort them by that field. The call takes an Enterprise Admin API key with `read:rbac_groups`; a key with the read-only `read:org_audit` scope can make it too.